The finance lead of a nonprofit has the hash of a payment to a printer, worth $100, and asks which bill it covers. No ready-made suggestions exist for bills, so a search is needed.

When the starting point is a transaction hash, the `tres-invoice-bill-matching` skill (TRES Finance plugin for Claude Code) uses a fallback search always for bills, and for invoices when the backend returns zero suggestions. Claude queries `erpBills` for an outflow or `erpInvoices` for an inflow. The amount window is `±20%` of the chosen sub-transaction's fiat value, which is $80 to $120 for this payment. The date window covers the 60 days up to the payment:

```
dateCreated_Range = [tx.timestamp − 60d, tx.timestamp]
```

The window ends at the payment because the skill holds that bills and invoices are issued at or before the payment, never after. It tells Claude not to bother with future-dated ones.